**Q: Synthflow connector: which tools create, remove or bulk-edit voice agents?**

The Synthflow connector in the Claude marketplace lists these among its tools for voice agents, the AI agents that make and take phone calls on Synthflow:

- `create_agent` creates a voice agent.
- `delete_agent` deletes one.
- `batch_update_agents_by_filter` updates agents as a batch, selected by a filter.

The bulk edit you're asking about is `batch_update_agents_by_filter`. These tools change your Synthflow workspace on your behalf. For `delete_agent`, the relevant statement in the listing is that destructive actions like deletions are clearly marked and confirmed.